`identity_token_provider` is the `WorkloadIdentityCredentials` argument in the Anthropic Python SDK that takes a function returning a SPIFFE JWT-SVID identity token. Here py-spiffe's `JwtSource()` connects to the SPIRE Agent socket at `SPIFFE_ENDPOINT_SOCKET`, and `fetch_svid` receives its `audience` as a set of strings. The federation IDs for Claude API access are passed alongside the function.

```python
import os
import anthropic
from anthropic import WorkloadIdentityCredentials
from spiffe import JwtSource

jwt_source = JwtSource()


def fetch_jwt_svid() -> str:
    return jwt_source.fetch_svid(audience={"https://api.anthropic.com"}).token


client = anthropic.Anthropic(
    credentials=WorkloadIdentityCredentials(
        identity_token_provider=fetch_jwt_svid,
        federation_rule_id=os.environ["ANTHROPIC_FEDERATION_RULE_ID"],
        organization_id=os.environ["ANTHROPIC_ORGANIZATION_ID"],
        service_account_id=os.environ["ANTHROPIC_SERVICE_ACCOUNT_ID"],
        workspace_id=os.environ.get("ANTHROPIC_WORKSPACE_ID"),
    ),
)
```